**Q: I cloned the assistant-ui example from anthropics/claude-quickstarts and can't find where it saves chats. Which database does it use?**

None. In the assistant-ui × Claude Managed Agents quickstart (`managed-agents/assistant-ui`), the Managed Agents session is the only state. The app has no database, no message store and no in-memory transcript. The sidebar is the result of `sessions.list()`. Opening an old chat replays `sessions.events.list()`. The live chat is the same reducer, the function that turns events into messages, folding the tail of new events. You can test this by restarting the dev server mid-conversation and reloading the page: the transcript comes back, because it never lived in the app. The setup guide warns that adding a table "just to remember the conversations" re-implements what the session already is.